**Letting cleanup handlers run when a background session ends**

Shell subprocesses still running in a Claude Code background session get a chance to execute their cleanup handlers, because SIGTERM reaches them ahead of SIGKILL. This ordering was introduced in release 2.1.160 on June 2, 2026. It applies to background-session teardown, whether triggered by `claude rm`, by `stop`, or by idle reaping.